**If a vault holds three credentials and I archive it, how many webhooks is that? And is there one for OAuth trouble?**

Four, provided your endpoint subscribes to both event types. Claude Managed Agents webhooks (beta) emit one `vault.archived` plus a `vault_credential.archived` for each credential inside the vault. Deletion follows the same pattern: one `vault.deleted` and one `vault_credential.deleted` per credential, with nothing left to fetch afterwards.

For OAuth problems, subscribe to `vault_credential.refresh_failed`. It fires when an `mcp_oauth` credential cannot be refreshed, either because the refresh token is invalid or because the OAuth server returned an irrecoverable error.